**`compact_20260112` on a message thread**

`compact_20260112` is the edit for compaction at a token threshold, and message threads (beta, the `thread` parameter of the Claude Messages API) accept it in only one form. It must set `pause_after_compaction` to `true`, which isn't the default of `false`, and it must have no `instructions`. This form is available on the Claude API, Claude Platform on AWS, and Claude in Microsoft Foundry. A request with `thread` that uses any other form returns a 400 error.